The postmortem-report skill in Anthropic's "Ship Your First Managed Agent" workshop asks for at least one chart in the postmortem PDF, and the chart must be drawn from real data. The agent computes it in its own script from the log file `/mnt/session/uploads/app.log`. As examples, the skill suggests p99 latency or error rate per minute for each paged service. The deploys must be marked on the chart.